**`local proxy` fails on Compose. I have localhost in the config**

*Claude Enterprise MCP tunnel on Docker Compose. I assumed "local proxy" meant localhost and set the proxy address that way. Now `doctor` fails that check.*

That address is the thing to change. On a Docker Compose install, `proxy.url` in `config/tunnel-client.yaml` should be exactly:

```
http://mcp-proxy:8080
```

The value is only half of the check, though. When the tunnel client's `doctor` command reports a `local proxy` failure, also read the proxy's logs and look up the error you find among the proxy errors. Reading those logs applies to Helm installs too, whereas the `proxy.url` check is specific to Docker Compose. Run any Compose commands from the install's deployment directory.